**Joining a running session on Bedrock**

A support engineer named Lucía has a runbook step for jumping into an agent's session from the terminal. It says to run `ant beta:sessions connect`. Her company now runs its agents on Amazon Bedrock, and she needs the step to match.

In the `ant` CLI, the official Claude Platform command-line tool, attaching to a session on Bedrock has its own command. She replaces the old line with `ant beta:bedrock:sessions connect`.

As part of the `beta:bedrock:*` family, this command goes to `https://bedrock.{region}.amazonaws.com/anthropic` and runs only on Bedrock, so Lucía sets the region first with `ANTHROPIC_BEDROCK_REGION` or `--bedrock-region`. If other credentials, such as `ANTHROPIC_API_KEY`, are in use, the command stops before sending anything and names them, unless `--base-url` is given on the command line with credentials sent there.